**Reading a `400` or `409` after changing a Bundle's domain entries**

Suppose you change the domain entries of a Bundle through the Claude Tag API (beta, for Claude Enterprise organizations only) and the error message mentions a "Bundle Domain". That term is the messages' name for a domain entry, which allows or blocks hosts. The HTTP status narrows the cause: within this group, `409` belongs to `domain_already_exists`, and every other code uses `400`. Together these responses are known as domain errors.